The Rome2Rio listing in the Claude marketplace names three situations in which the plugin can be used. The first is comparing transport modes, the second is mapping a complex itinerary, and the third is making on-the-go decisions. For all three, the listing claims that Rome2Rio "makes it easy to understand your options and choose the best way to get there."